`roles/claude.admin` and `roles/claude.user` are the IAM roles that set your access to OpenTelemetry destinations on Claude Models on Google Cloud (Anthropic managed). A destination tells the API where to send spans and how to authenticate. With `roles/claude.admin`, you can open the Console and add and change destinations. With `roles/claude.user`, you can view destinations with the API. On Claude Platform on AWS, you sign in to the Console through the AWS Console.